No client-side rewrite makes rolling truncation, a per-turn pinned document, tail-kept compaction or background compaction append-only on the Claude API when the on-demand compaction beta, `compact-2026-09-04`, is not in use. On Claude Opus 5.5 and other preserved-thinking models, `thinking` blocks in the retained turns stop matching the history, and the default result of an enforced mismatch is a 400 error. One response removes the thinking from the turns that are kept; the recommended design is simple, synchronous compaction. The remaining option opts in to dropping mismatched blocks from the swap onward by sending `drop_block`.